A help desk technician is about to wipe three folders that look to him like throwaway display data, hoping to reset a user's odd window arrangement. The user, a paralegal, has a half-written message with an attachment that she hasn't sent. In Claude Desktop on third-party (3P), `IndexedDB/`, `Local Storage/`, and `Session Storage/` in the application-data directory do hold renderer-side UI state, meaning things like window layout, recent folders, and preferences. They also hold messages that the user typed and didn't send, and these can include the files attached to them. Her draft and its attachment can be in the very folders he wants to clear, so he should ask about unsent messages before he deletes anything there.